During the day, Farah sits beside Claude Code and likes to approve anything unusual. Over lunch she leaves it refactoring her mobile app, and she would rather have it turned away from anything new than find it waiting on a question.

With Bash sandboxing on, her permission mode decides two requests: a command connecting to a host she hasn't allowed, and an unsandboxed command needing approval. Manual and `acceptEdits` modes ask her in both cases, which suits her time at the desk. In `dontAsk` mode, the host is blocked and the unsandboxed command is denied, which suits the lunch break.

Two exceptions apply. A denied domain, `strictAllowlist`, or the managed `allowManagedDomainsOnly` setting can refuse a host before the mode sees it. Some unsandboxed commands can also skip approval, such as read-only excluded commands.